The first and second installs of a Claude Enterprise MCP tunnel overlap during a certificate option change, where the second install replaces the first and uses the new option. While the two are connected, either of them can receive any request. Each also counts toward the tunnel limits, including the maximum of three tunnel clients (pods and hosts) across all installs, beyond which a client can be refused.